Subskill 1, Intake & Assessment, is the first of two stages in the prior-auth-review-skill from Anthropic's anthropics/healthcare repository. Claude is told to read and follow `references/01-intake-assessment.md`. The stage has six steps: collect the prior authorization request information, validate provider credentials and codes, search coverage policies, extract clinical data, assess medical necessity against policy criteria, and generate a recommendation of APPROVE, DENY or PEND. The skill's README adds that recommendations are drafts requiring human review, and that in default mode the AI recommends only APPROVE or PEND.